Only four bugs turned up, a different memory allocator changed nothing, memory profiling seemed too risky on a heavily loaded single-instance process, and a restart gained under a day. Those were the results of the search for quick fixes in March, when memory ran up against its limit by mid-afternoon on most weekdays. The process in question ran Anthropic's test impact analysis service, according to Sachin Malhotra's article of September 14, 2026.